**Validation scripts in Agent Skills: error messages**

A validation script in an Agent Skill checks Claude's work, for example a plan file written under the plan-validate-execute pattern, where a plan is checked before it is carried out. Such a script should be verbose and should report specific errors, because the message is what helps Claude fix the issue. A good example reads:

```
Field 'signature_date' not found. Available fields: customer_name, order_total, signature_date_signed
```

The message identifies the field that failed and lists the valid field names.